Capturing a Zoom meeting's mixed audio to disk with the Meeting SDK for Linux comes down to writing each incoming buffer to a file and registering the class that does the writing. The Zoom plugin's scenarios guide for Meeting SDK Linux handles the write inside the `onMixedAudioRawDataReceived(AudioRawData* data)` callback:

```cpp
audioFile.write((char*)data->GetBuffer(), data->GetBufferLen());
```

It then subscribes an instance through the raw audio helper:

```cpp
auto* audio_helper = GetAudioRawdataHelper();
audio_helper->subscribe(new AudioRecorderDelegate());
```

Here `AudioRecorderDelegate` is a subclass of `IZoomSDKAudioRawDataDelegate`.